An API key sits in the build pipeline of a podcast-hosting startup, where its one job is sending member invitations for the Claude Console organization. Its owner, Greta, thinks of it as harmless and notices that it has kept working through January 2027.

It likely kept working because of a setting. On January 7, 2027, API keys stopped being able to perform sensitive actions, such as inviting members, by default. To keep existing scripts running, Anthropic turned on the setting that lets API keys perform sensitive actions for most organizations whose keys had recently performed them.

The setting reaches further than invitations: it also lets API keys manage admins. Greta should ask an admin of the organization to check whether it is on. The recommended credential for sensitive actions is an access token, which her pipeline can use for its invitations.